# How to Gather the Inputs for a Quarterly Estimate with tax-season-organizer

Quarterly mode in the tax-season-organizer skill, part of Anthropic's Small Business plugin, estimates US federal tax from a profit and loss report (P&L). These steps follow the skill's instructions to Claude for a business that has NetSuite as its ledger and also has Square, Ramp and Expensify connected.

1. **Take the P&L from the ledger.** In NetSuite, run it through `ns_runReport`. Capture the same fields as the skill's QuickBooks path: total income, total expenses and the net figure. NetSuite's other route, `ns_runCustomSuiteQL`, returns vendor bill payments by payee and belongs to the year-end path, where the vendor record's tax-ID field stands in for the signal that a W-9 is on file.

2. **Check income against Square.** Square's payments list gives gross card receipts for the period. Its only use is to confirm that the ledger's income line is not missing a location, and it never replaces the P&L. Cover every location, since `ListPayments` called without `location_id` returns the main one alone.

3. **Read Ramp card spend by category.** This feeds the expense side. Spend that has not yet synced to the ledger is unknown to the P&L, so list it as a named adjustment instead of folding it in silently.

4. **Search Expensify for deductions.** Access is read-only search. Take the category-grouped expense totals, then filter for expenses that have no receipt attached and report both their total and their count. The accountant acts on that line, because a deduction without a receipt may not hold.

Ramp and Expensify play smaller parts at year end. Ramp's vendor and bill records only cross-check a payee list built from the ledger, and Expensify lacks the contractor payee detail that a 1099 list needs, so no list is built from it.